Stopping the study intervention while safety follow-up continues, and requesting permission to follow pregnant women to pregnancy outcome, are example changes to study procedures when a trial participant becomes pregnant. A protocol states such modifications alongside its pregnancy policy and procedure and its mechanisms for reporting to the Data Coordinating Center or NIH, the Investigational New Drug (IND) or Investigational Device Exemption (IDE) sponsor, study leadership, the IRB and regulatory agencies. These instructions are in 8.3.9 of FDA-Clinical-Protocol-Template.md, from the clinical-trial-protocol skill in anthropics/healthcare.